# Test plan: confirming what a Viewer identity can and cannot do

This plan verifies a grant of `roles/claude.viewer` on Claude Models on Google Cloud (Anthropic managed). Each API route requires one Google Cloud IAM permission, and Google Cloud returns HTTP 403 when the caller doesn't hold it. Skip any route that isn't available to your organization.

The Python table below records the method, route, required permission and whether Viewer holds that permission.

```python
CASES = [
    ("GET",  "/v1/agents/{agent_id}/versions", "agents.get", True),
    ("POST", "/v1/agents", "agents.create", False),
    ("POST", "/v1/agents/{agent_id}", "agents.update", False),
    ("GET",  "/v1/sessions/{session_id}/events", "sessions.get", True),
    ("POST", "/v1/sessions/{session_id}/events", "sessions.update", False),
    ("GET",  "/v1/environments/{environment_id}/work", "environments.get", True),
    ("GET",  "/v1/environments/{environment_id}/work/stats", "environments.get", True),
    ("GET",  "/v1/environments/{environment_id}/work/{work_id}", "environments.get", True),
    ("GET",  "/v1/environments/{environment_id}/work/poll", "environments.processWork", False),
    ("GET",  "/v1/vaults", "vaults.list", True),
    ("GET",  "/v1/vaults/{vault_id}", "vaults.get", True),
    ("GET",  "/v1/vaults/{vault_id}/credentials", "vaults.get", True),
    ("GET",  "/v1/vaults/{vault_id}/credentials/{credential_id}", "vaults.get", True),
]
```

**Agents.** Version history is readable by Admin, User and Viewer. Creating or updating an agent should fail, because those permissions belong to Admin and User only.

**Session events.** One path has two outcomes. Reading passes under all three predefined roles, and sending is restricted to `roles/claude.user` and `roles/claude.admin`.

**Work queue.** Monitoring an environment's queue, its statistics and a single work item needs nothing beyond `environments.get`. Polling is the exception among the GET routes: it needs `environments.processWork`, so expect HTTP 403.

**Vaults.** All four reads should succeed. Listing vaults uses `vaults.list`, a separate permission from `vaults.get`, and Viewer holds both. A successful credential read contains no secrets, because the platform never returns a credential's secret fields.